Nadia contributes to an open-source client library and usually ports each protocol proposal by studying its sample code. She searches for an example build showing how to retire the folder-listing, model-completion and log-message features, finds none, and assumes she missed a link. Those features are Roots, Sampling and Logging in the Model Context Protocol (MCP).

Nothing is missing. SEP-2577, created on 2026-04-14, stated that no reference implementation is required, because it only marks existing functionality as deprecated and introduces no new protocol behavior. Its changes were schema annotations and documentation notices. Each deprecated item SHOULD receive a JSDoc tag like this TypeScript example:

```typescript
/**
 * Present if the client supports listing roots.
 *
 * @deprecated Deprecated as of this specification version. Will be included
 * in all versions released within one year, then may be removed.
 */
roots?: {
  listChanged?: boolean;
};
```

Nadia's message handling stays as it is.